**Rendering and removing a peer's video in Vue 3 with the Zoom Video SDK**

Showing another participant's video when it starts, and detaching it otherwise, takes one handler in the Vue 3 example from the Zoom plugin for Claude. It branches on the `action` field of a payload that also holds the `userId`; `stream` and `videoContainer` are refs for the media stream and the container element.

```typescript
if (payload.action === 'Start') {
  const element = await stream.value.attachVideo(
    payload.userId,
    VideoQuality.Video_360P
  );
  videoContainer.value.appendChild(element);
} else {
  await stream.value.detachVideo(payload.userId);
}
```

Registration happens with `zmClient.on('peer-video-state-change', handleVideoChange)`, so the event that drives this logic is `peer-video-state-change`.